# Questions and Answers: Claude Cowork and the Web

Claude Cowork is the paid-plan feature (Pro, Max, Ultra, Team and Enterprise) in which Claude carries out multi-step tasks for you.

**What can Cowork do on a website?**
For tasks that touch websites, Claude can open sites, read pages, click, type and fill in forms.

**Do I need to install a browser extension?**
Not on desktop. By default, Claude uses a browser built into the Claude Desktop app, and there is nothing to install. If you already use Claude in Chrome, Claude works in your own browser instead. **Settings > Cowork** lets you change the preferred browser anytime.

**Do network egress permissions restrict all of Cowork's web access?**
No. Cowork respects your current network egress permissions, which govern outbound network access, but web fetch, web search and MCPs, Claude in Chrome among them, fall outside those permissions. This matters because Cowork's internet access and agentic nature bring unique risks.

**Can web fetch open any address?**
It cannot. The tool runs server-side and is limited to search results and URLs you've shared.

**Who can switch these tools off for an organization?**
Owners on Team or Enterprise plans can. **Organization settings > Capabilities** is where they turn off web search for Cowork and Chat, and **Organization settings > Claude in Chrome** is where they turn off Claude in Chrome.

**How do I remove a task once it's done?**
Choose "Delete" from the "⋮" menu next to the task, or select tasks in the Tasks list and use the trash icon. Removal from your history is immediate, while deletion from backend storage happens within 30 days.